**Letting Claude for Government users move their own data**

For users to carry Claude Desktop data from one computer to another themselves, a Claude for Government administrator has to allow it first. The transfer takes the form of an unencrypted zip file holding the data of the user's computer account. Import isn't limited to the person who made the file: anyone in that tenant with the same setting enabled can load it. The Claude for Government service never handles the file and records neither the export nor the import. The setting, off unless an administrator turns it on, is **Export and import between computers**.